A school's educational technologist opens the data file behind a generated history lesson and wants to trace how the written outline turned into boxes, labels and lists on the page. The social studies reference of the `k12-lesson-plan-creation` skill, in the GitHub repository anthropics/k12-teacher-skills, spells out the mapping.

The lesson plan's sections become the `sections` array of `lesson.json`, the file written in the skill's "Step 5 — Output". The template's formatting hints then map to the block types that the renderer understands:

- blockquotes become `callout` blocks
- bold labels become `labeled` blocks
- lists become `bullets`

One case she will meet near the top of a plan is the state standard, which is quoted verbatim in a `special` callout within "At a glance".